If `$(go env GOPATH)/bin` is absent from `PATH` after a source install of the Claude API command-line tool, append it:

```bash
export PATH="$PATH:$(go env GOPATH)/bin"
```

The step matters because that folder is where Go places the installed binary. It can be skipped when the folder is already listed. The source install itself needs a Go toolchain at version 1.26.11 or above, and it is the `go install` route for the `ant` CLI:

```bash
go install github.com/anthropics/anthropic-cli/v2/cmd/ant@latest
```